The `truncated` flag on a `text` block in a Claude Compliance API local session transcript is `true` when citation metadata was stripped from that block. Local sessions are those running on users' machines in Claude Enterprise organizations. A typical case is an answer that draws on web search results: the API returns the answer's text and omits the source citations attached to it.